**Q: Can my MCP server show an actual chart inside Claude, or is it limited to returning text?**

It can show UI. The feature is called an MCP App: interactive UI that your MCP (Model Context Protocol) server renders inside a Claude conversation. An interactive chart is one example, and an interactive map is another.

An MCP App isn't a separate product that you host alongside the server. You build it as part of your own MCP server, using the MCP Apps SDK, whose API reference is at https://modelcontextprotocol.github.io/ext-apps/api/index.html. So the starting point is an MCP server that you already have or are building, and the SDK is what you use to make that server display UI in Claude.